**Getting a new version of an in-house Claude plugin to people**

Suppose a company on a Team or Enterprise plan has fixed a bug in its own Claude plugin and wants everyone to have the fix. The path to each person differs: members who got the plugin through organization settings on claude.ai wait for a sync of the marketplace (the repository listing the plugin), while developers who got it through Claude Code managed settings rely on auto-update for that marketplace. Both paths begin with the same release step, which is pushing to the plugin's Git repository.